**Our long-running agent is pinned to Claude Mythos 5 and we're migrating to InvokeModel on bedrock-runtime. Will async compaction carry over?**

Not with that model. Claude Mythos 5 isn't listed for background (async) compaction on Amazon Bedrock (bedrock-runtime), although the two newer Mythos versions are. The beta, which summarizes a conversation while new turns keep flowing, supports these models there:

- **Fable:** Claude Fable 5.2, 5.1 and 5
- **Mythos:** Claude Mythos 5.2 and 5.1
- **Opus:** Claude Opus 5.6, 5.5, 5, 4.8, 4.7 and 4.6
- **Sonnet:** Claude Sonnet 5.6, 5.5, 5 and 4.6
- **Haiku:** Claude Haiku 5.5

To stay in the Mythos family, you would move to 5.1 or 5.2. Send the `compact-2026-09-04` beta in the InvokeModel request body.